In Managed Agents, thinking (Claude's reasoning before it answers or acts) is permanently on, and no setting switches it off. The ability to turn off thinking belongs only to the Messages API, where `thinking.type` controls it on the models that allow it. Someone building with Managed Agents on Claude Platform has a different control for the same goal of faster or cheaper responses: reduce the effort setting on the agent's model.